**I assumed Robin (Workplace) for Claude was just a desk-booking helper. Is that all it does?**

No, desk booking is only one of its two areas. The Robin (Workplace) integration for Claude also covers workplace planning, which comes in two forms: stack planning, which looks at how a building's desks are divided across floors and departments, and scenario planning, which drafts seat assignments on a floor plan. The planning half has a condition attached: it is for workplace teams that hold Robin's planning permissions. Desk booking is the side for finding, reserving and changing desks.